`req.headerConfig` is the request property that carries the Zoom access token to route handlers in the Zoom plugin's S2S (Server-to-Server) OAuth with Redis example, part of the anthropics/knowledge-work-plugins repository. The `tokenCheck` middleware sets it once it has a token, and the route handler then passes it along when making the Zoom API request.

```javascript
req.headerConfig = {
  headers: {
    Authorization: `Bearer ${token}`
  }
};

next();
```